An astronomy club's image-stacking helper relies on an old synchronous library that crunches photos for a minute without yielding. The developer exposed it to a Managed Agents session (beta) as a custom tool, one that the client's own Rust code executes, and calls it from the event loop through this closure:

```rust
let run = |id: &str, name: &str, input: &serde_json::Value| {
    let output: String = run_custom_tool(name, input);
    send(UserEvent::user_custom_tool_result(id, output))
};
```

While `run_custom_tool` works, the loop reads nothing from the session's event stream. Slow work should leave the loop, and the kind of code decides how. Blocking code like this library goes into `spawn_blocking` instead of `tokio::spawn`. A blocking approval step, such as waiting on a terminal prompt, gets the same treatment. The loop then keeps calling `stream.try_next()`, and the result is sent with `user_custom_tool_result` when it is ready.